**Reading `updated_fields` on `ccr_agent_proxy_profile_updated`**

`ccr_agent_proxy_profile_updated` is recorded when the instructions, repositories, or plugins of a Claude Tag Bundle change; in Activity Feed event names, a proxy profile is a Bundle. Its `updated_fields` list uses these names:

| Bundle part | Name |
| --- | --- |
| Instructions | `system_prompt_addendum` |
| Repositories | `github_installation_permissions` |
| Plugins | `plugin_ids` |

The event shows that instructions changed, but their text isn't in it. Events are recorded while the Compliance API is on. The Claude Tag API is a beta feature for Claude Enterprise organizations only.